Shoppers at an online bike store chat with a bot on Claude Fable 5.2. A size-chart lookup is welcome on most turns, but at checkout the app can't continue until the shipping-quote tool runs. Forcing the tool returns a 400 error on this model, so `tool_choice` stays at `{type: "auto"}`.

Where the instruction goes depends on how much the call matters. For the size chart, put the instruction in the `user` turn. For the shipping quote, which the application requires, append a mid-conversation `role: "system"` message after the latest `user` turn. Name the tool, state that the call is required for this turn, and tell Claude to open its response with it. Mid-conversation system messages are available only on some platforms, so check that yours supports them.